An analyst at an insurance firm charts session counts from the Claude Enterprise Analytics API and wants to draw one vertical line marking the day the counting method changed. No single date describes it.

The change announced on November 20, 2026 redefined when a chat in Chat and Cowork unified counts as a session. It reaches chats gradually, and existing chats can change later than new ones. Until the change reaches a given chat, that chat follows the previous rule, under which it counted as a session after moving into a Cowork cloud session (a sandbox where Claude runs code).

Activity from before a chat changed over is not recounted. The API also does not show which rule a chat follows, so the analyst cannot split the data by rule. A shaded transition period with a note fits the chart better than a line.